`design-mcp-workflow`, a skill in the partner-built Zoom plugin for Claude in the anthropics/knowledge-work-plugins repository, closes with a "Common Mistakes" list of three items for Zoom MCP designs, where clients reach Zoom through tool calls. The first is using MCP for deterministic backend jobs that should stay in REST. The second is treating MCP as a replacement for all API design. The third is ignoring client transport support and auth requirements.